A solo practitioner is waiting for research on both sides of an unsettled question in Texas law. He would like to follow the progress, but he does not want a screen filled with identical "still working" messages.

The `cocounsel-legal:deep-research` skill, which runs Westlaw Deep Research in the CoCounsel Legal plugin, addresses this. Claude checks the job's status repeatedly while the research runs, a step called polling. During that time the skill tells Claude to communicate in plain language, as if narrating the research process. It should update the user only when there is something new to say, which means that a step has completed or a new step has started. Repeating the same status is ruled out. The skill's communication rules also bar any mention of polling or status checks, so the updates describe the research itself.